**Q: My call to `client.join()` in the Zoom Video SDK for Web threw an error with a `type` field. What do the different values mean?**

The Video SDK for Web guide in the partner-built Zoom plugin for Claude handles three values of `error.type` from `client.join()`:

- `INVALID_PARAMETERS` is logged as invalid join parameters. The join call takes `topic`, `signature`, `userName` and an optional `password`.
- `INVALID_OPERATION` is logged as a duplicate operation.
- `INTERNAL_ERROR` is logged as service unavailable.

For each of these three, the guide's code also prints `error.reason` next to the label. An error whose type is none of them goes to a default case, which runs `console.error('Join failed:', error)` and so logs the entire error.